A florist named Priya opens a three-slide Instagram post she was about to publish and finds that slides two and three show clouds over green hills instead of bouquets. She had supplied only one photo.

The gotchas file for the social-content-engine skill, part of Anthropic's small-business plugin, explains the cause. Multi-image Canva social templates, such as Instagram carousels and product grids, can have 3+ image slots. When the brief provides fewer photos than the template demands, the unfilled slots silently render Canva's stock landscape graphic, and the design looks "complete" until the owner opens it. The file limits this warning to social templates with multiple image slots. Email rows in the content calendar are not affected, because the skill skips Canva entirely for email. For Priya's post, the number of photos needs to be checked against the number of slots before generating.